**Q: After a tool-use limit or compaction limit error in Claude Managed Agents, is my session dead, or can I keep going?**

You can usually continue. In the beta Managed Agents API, both `tool_use_limit_reached_error` and `compaction_limit_reached_error` end the current turn. The thread goes idle with `stop_reason: retries_exhausted`, and your next `user.message` starts a new turn. A child thread is different: it terminates after going idle.

Two exceptions affect code that waits for that idle state. If the session has `async_tools` enabled, the thread can stay `running` first. The thread can also go idle with `requires_action`, without terminating, when a tool call is still waiting on the client. Handle both cases instead of assuming that `retries_exhausted` always arrives right away.